A knitting-pattern assistant on Claude Opus 5.5 adds a row-by-row tip before many replies. Its developer fears that sixty stale tips inflate every bill and has drafted a cleanup job to delete them.

The job is unnecessary if the tips are turn-scoped system messages: `role: "system"` entries with `clear_at: "next_user_message"`, in beta on the Messages API with the `mid-conversation-system-clear-at-2026-08-21` header. As soon as a later user message exists, a tip is cleared, meaning the model no longer receives its text. Token accounting tracks what renders, so the sixty cleared tips add zero input tokens to the usage in the response and zero to a token count.

Deleting them would be a mistake, because cleared messages are still conversation history and must be resent verbatim. On models with preserved thinking, dropping one makes later thinking blocks fail the prefix check and can trigger a 400 error.